`Limit` is a field of `anthropic.MessageBatchListParams`, the struct that the Claude Go SDK takes when listing Message Batches (asynchronously processed groups of Messages API requests). Its value is set through the `anthropic.Int` helper, which wraps the number. A limit of 20 is written `Limit: anthropic.Int(20)`, as in this call to the auto-paging list method:

```go
iter := client.Messages.Batches.ListAutoPaging(ctx, anthropic.MessageBatchListParams{Limit: anthropic.Int(20)})
```